**Our busiest Slack channel is eating the Claude Tag budget. I figure we're charged for every message it reads, so should I just cut the limit?**

Reading the channel isn't billed. The cost comes from working sessions: a channel where Claude Tag follows every message uses more budget than a mention-only channel because Claude Tag starts more sessions on its own.

Where volume is high and value is low, the first lever is setting How Claude participates to "Only when @-mentioned". Try that before changing the spend limit. A channel member in your Claude organization can change it on the channel's Configure page unless Channel member edits is set to Block, and an Owner or Claude Tag admin can change it on the channel's page in Organization settings.